**Two different design chores, two commands**

A solo designer at a small clinic-booking company, Hana, has two problems. She has nobody to give her an organized second opinion on a new appointment screen, and her shared component library has grown without anyone writing it down.

The Design plugin for Claude Cowork has a command for each. For the screen, she runs:

```
/design-critique
```

It comes already structured to review a screen and returns design feedback on usability, hierarchy and consistency. For the component library, she runs:

```
/design-system
```

That command audits, documents or extends a design system, so it covers her need to get the existing library documented. Both commands ship with the Design plugin, which Hana adds first. In an organization where an admin manages plugins, the plugin may not be available to her yet.